Halfway through a long refactoring day in Claude Code, a backend developer named Priya wonders whether the review playbook she ran first thing in the morning will still be in Claude's memory after the conversation gets condensed. She has run several other playbooks since then.

Those playbooks are skills: folders in `.claude/skills/` whose full instructions load when they are invoked. When Claude Code compacts the conversation, it re-injects the skills that were invoked, but only up to one total budget shared across all of them. If a session has invoked many skills, the oldest are dropped first. Priya's morning skill is the earliest one she invoked, so it is first in line to go once the shared budget is exceeded, and the recently invoked skills are the ones that survive.